Some developers want to be asked before each command runs or each change is made, while others prefer a hands-off style. Claude Code, the agentic coding tool from Anthropic, supports both through its permission modes. The hands-on choice has it check with you first. The hands-off choice is named auto mode, and in it most actions are screened by a safety check running in the background rather than by you.